Linear, Asana, Jira and Confluence fall under Issue tracking in Claude Tag's connection guides. Linear and Asana each have a guide of their own, while Jira and Confluence are handled together in a single guide named Connect Jira and Confluence. These guides tell an admin how to create the credential with a dedicated account for Claude, what goes into the connect form, and which URL to enter as the **Allowed websites** value.